A product analyst wants to chart how colleagues rate the company's Claude usage reports and plans to pull scores and comments from the activity log.

The Compliance API will not supply them. The activity `claude_insights_report_feedback_submitted`, returned by GET `/v1/compliance/activities`, notes that someone submitted feedback on a Smart Report, and `report_id` (such as "insr_01HX...") identifies which report was rated. The ratings and any written comment from the member are left out of the event.

Three kinds of people can produce it: an organization admin, the delegate who ran the report (a member allowed to run reports on a limited scope), or a member the report was shared with. Filtering with `activity_types[]=claude_insights_report_feedback_submitted` lets the analyst count feedback submissions per report, but a chart of scores cannot be built from these events.